**Activating the `/mnt` link after editing `synthetic.conf`**

Once `/etc/synthetic.conf` contains the `mnt` line, the link itself still has to be created, and no reboot of the Mac is necessary. For a self-hosted Claude Managed Agents worker with memory stores (beta), the target state has two signs in the output of `ls -ld /mnt /mnt/memory`: line one finishes with `/mnt -> System/Volumes/Data/mnt`, and line two names the worker's user as the directory's owner. The tool that creates the link is `apfs.util` with the `-t` option:

```bash
sudo /System/Library/Filesystems/apfs.fs/Contents/Resources/apfs.util -t
```